**reg-feed-watcher with an empty feed configuration**

`reg-feed-watcher` is the skill in the regulatory-legal plugin of Anthropic's claude-for-legal repository that pulls regulatory feeds. If its feed configuration is empty, it directs Claude to run the Federal Register API only and to append a note that opens: "This output used only the free Federal Register API because your configuration doesn't list direct RSS or paid feeds." The rest of the note says feeds can be added with `/regulatory-legal:cold-start-interview --redo` or by editing `~/.claude/plugins/config/claude-for-legal/regulatory-legal/CLAUDE.md`.